`system`, `tools` and the opening message remain protected even from changes meant to repair preserved thinking. On Claude API models that check `thinking` blocks against the conversation that produced them (Claude Fable 5.2, Claude Mythos 5.2, Claude Fable 5.1, Claude Mythos 5.1, Opus 5.5+, Sonnet 5.5+, Claude Haiku 5.5), a fix touching any of the three is one more edit to what was already sent. During a rollout, conversations in progress therefore continue with the versions from their last successful request, apart from some exceptions.